Skill triggering is the step in which Claude decides whether to call a skill, meaning a set of custom instructions defined in a SKILL.md file. According to Anthropic's guide "How to create Skills" (November 19, 2025), Claude makes this decision by evaluating skill descriptions against the user's request to determine relevance. The guide states that the process "isn't keyword matching," because Claude understands semantic relationships. It adds a warning: vague descriptions reduce triggering accuracy.